**Telling Zoom RTMS media messages apart by number**

Audio, video, screen share, transcript and chat all reach a Zoom RTMS client over the media WebSocket, and the `msg_type` number shows which kind each message is. Numbers 14 through 18 cover them in that order, as `MEDIA_DATA_AUDIO`, `MEDIA_DATA_VIDEO`, `MEDIA_DATA_SHARE`, `MEDIA_DATA_TRANSCRIPT` and `MEDIA_DATA_CHAT`. Before that data flows, the client sends its media parameters as type 3 and receives type 4 in return. The partner-built Zoom plugin's manual WebSocket example (anthropics/knowledge-work-plugins) calls those `DATA_HAND_SHAKE_REQ` and `DATA_HAND_SHAKE_RESP`. Its handshake looks like this, with the audio and transcript params shortened:

```javascript
ws.send(JSON.stringify({
  msg_type: 3,                    // DATA_HAND_SHAKE_REQ
  protocol_version: 1,
  meeting_uuid: idValue,
  rtms_stream_id: streamId,
  signature: signature,
  media_type: 9,                  // AUDIO(1) | TRANSCRIPT(8)
  payload_encryption: false,
  media_params: { audio: { /* ... */ }, transcript: { /* ... */ } }
}));
```